**I'm curious about something. Once a team has a working AI agent, the temptation must be to pile on every feature people ask for. What did Rocket Money's people say was the hard part as they rolled out Rowan?**

They pointed to restraint. In Anthropic's case study on Rocket Money, the team behind Rowan, the company's Claude-based financial agent that works over text message, said the discipline in the rollout was staying focused rather than saying yes to everything. The team had gained capacity to expand what Rowan can do, partly because its monthly code commits rose from 11 in December 2025 to 128 in July 2026. Even with that capacity, and as Rowan began its phased private rollout to its first paying users, the team said the discipline lay in keeping the agent focused.